**My Claude Managed Agents agent talks to two MCP servers, and their credentials sit in separate vaults. Am I limited to one vault per session in the Ruby SDK?**

No. The parameter on `client.beta.sessions.create` is plural, `vault_ids:`, and it takes an array. A session can attach a single vault or several, so list both:

```ruby
session = client.beta.sessions.create(
  agent: agent.id,
  environment_id: environment.id,
  async_tools: {type: "enabled"},
  vault_ids: [github_vault.id, slack_vault.id]
)
```

A vault is where credentials are stored for the MCP server URLs that the session's agent declares in `mcp_servers`; the declarations themselves contain no auth. With just one vault, the brackets stay: write `vault_ids: [vault.id]`. Vault IDs look like `"vlt_01ABC..."` and come from `client.beta.vaults.create`. These calls belong to the SDK's beta namespace.